Ticketing software for a small theater runs entirely on one virtual machine. Its maintainer wants Claude to check seat availability in a private service, has never set up this kind of link, and fears needing a whole cluster for it.

No cluster is required. MCP tunnels on Claude Platform, in research preview, connect a workspace to private Model Context Protocol (MCP) servers through a tunnel stack: the `cloudflared` connector and a proxy, both running in your network. Docker Compose is the deployment choice for a single host such as this VM, and also for local testing. Helm, using the Anthropic Helm chart, is the choice for a Kubernetes cluster.

As a newcomer, the maintainer should begin with the MCP tunnels quickstart. It pairs Docker Compose with a sample MCP server and is the shortest route to a working tunnel, to be done locally before configuring production.